Only 7 of the 900 lines in the device log matter (5 ERR, 2 WARN), according to the support-desk as-tool plan of 2026-10-09 in Anthropic's single-agent-loop-kit. A filter by log level would cut the read to a few hundred tokens. In that case the plan would treat calling `diagnostics` as a tool as merely a stopgap, and would prefer the verdict `fold`: dissolving the subagent into the main agent with a better tool. Whether such filtering is possible was left as a question for the example's diagnostics team about `fetch_device_logs`.